**Lab exercise: predict the results when a computer use action is unimplemented**

*Setting.* A Python prototype on the Claude API declares `computer_toolset_20260801` with all 17 member tools (actions) enabled, but only three have handlers. The dispatcher, `handle_computer_action(name, tool_input)`, matches `screenshot`, `left_click` and `type`, and ends with:

```python
raise ValueError(f"Unknown or unimplemented member: {name}")
```

For each computer `tool_use` block, the processing function runs this, with `failed` starting as `False`:

```python
if failed:
    result["content"] = NOT_EXECUTED
    result["is_error"] = True
else:
    try:
        result["content"] = handle_computer_action(block.name, block.input)
    except Exception as err:
        result["content"] = f"Error: {err}"
        result["is_error"] = True
        failed = True
tool_results.append(result)
```

`NOT_EXECUTED` is the string `"Not executed: an earlier computer action in this turn failed."`

*Problem.* One response holds a batch action, meaning several calls in a single turn: `left_click`, `scroll`, `type`, `screenshot`. How many results come back, and what does each contain?

*Solution.* Four results come back, one for each block.

1. `left_click` runs and gets its normal string result.
2. `scroll` has no handler, so the `ValueError` is raised. The `except` clause turns it into an error result with the content `Error: Unknown or unimplemented member: scroll` and sets `failed`.
3. `type` has a handler but is never run. It gets the `NOT_EXECUTED` text with `is_error` set.
4. `screenshot` is treated exactly like `type`.

*Discussion.* The last two are skipped because Claude planned them on the assumption that the scroll had happened. The `append` sits outside the `if`/`else`, so successful, failed and skipped actions all produce a `tool_result`, and the flag decides only whether an action executes. All four results, including the three errors, carry `"toolset_name": "computer"`.